An engineering manager, Ingrid, hears that an MCP community group favoured a new tool label in discussion. She is about to tell her team to treat it as part of the protocol and schedule the work for next sprint.

She should hold off. The MCP Tool Annotations Interest Group issues recommendations and does not make binding decisions; binding specification changes are explicitly outside its scope. The Model Context Protocol specification changes through the SEP process, in which proposals called SEPs are put forward. Support from the Interest Group therefore does not mean an annotation has entered the specification. Ingrid should follow the relevant SEP and its status instead. As of the group's charter dated 2026-04-20, the four SEPs on its initial agenda (SEP-1862, SEP-1913, SEP-1984 and SEP-2417) all had Draft status.